**Letting Claude choose the pace or the prompt of a repeating task**

In Claude Code, a recurring prompt doesn't need a fixed schedule. Claude sets its own pace between iterations when you run the `/loop` skill (alias `/proactive`) with no interval. The task itself can also be left unstated: give `/loop` no prompt, and what runs is either your `loop.md` file or the built-in maintenance prompt. In both cases the repetition lasts while the session is open.